An AWS organization policy at a snow-removal dispatch company refuses outside accounts, and the cloud lead must pick how wide an opening to make for Anthropic. He has one change window and wants to know which choice has a track record.

For customer-owned storage on Amazon S3 in Enterprise Frontier Safeguards (beta), Anthropic has seen **Test setup**, the Claude Console's check of the bucket setup, pass only with the account-wide exception. A narrower exception should be enough if it allows `sts:AssumeRole` and `sts:SetSourceIdentity` from IAM roles in Anthropic's account whose names start with `anthropic-storage-broker-` or `anthropic-review-broker-`.

Should he go narrow, a passing test has a blind spot. **Test setup** never tries the `review` role, so a pass doesn't show that `anthropic-review-broker-` is covered. He reads the policy himself to confirm both prefixes are there.